**What goes in the "Safety and Other Assessments" part of the protocol template that comes with Anthropic's clinical-trial-protocol skill?**

That is Section 8.2 of the FDA clinical protocol template bundled with the clinical-trial-protocol skill in the anthropics/healthcare GitHub repository. The template is a suggested format for Phase 2 and 3 trials run under an Investigational New Drug (IND) or Investigational Device Exemption (IDE) application. Section 8.2 tells the writer to list and describe every study procedure and evaluation that monitors safety and supports understanding of the safety of the study intervention, meaning the drug, biologic or device. It also covers procedures done for other purposes, with screening, eligibility and enrollment given as examples.